Duplicate connections to Zoom Realtime Media Streams (RTMS) can result from a slow webhook handler: when the reply is delayed, Zoom retries. The prevention given by the zoom-rtms skill from the partner-built Zoom plugin (anthropics/knowledge-work-plugins) is to return HTTP 200 immediately, ahead of reading the event or connecting to the stream. In the skill's example, the first line of the handler is `res.status(200).send()`.

```javascript
app.post('/webhook', (req, res) => {
  res.status(200).send();  // CRITICAL: Respond immediately!

  const { event, payload } = req.body;
  // ...
});
```